The Usage page in the Claude Console reports API usage for a Claude Platform on AWS organization, but the data does not always arrive immediately. Usage can take a few minutes to appear. A developer who opens the page directly after making the first API call may therefore find that it shows no data yet.